An associate at a law firm has three jobs on his desk this week: checking the citations in a brief, comparing the rules across several states, and reviewing a stack of documents in a table. He asks a colleague whether Claude has tools aimed at work this specific.

His colleague points him to the gallery of artifacts in Claude for Legal. Artifacts there are interactive tools for specific legal tasks, and Anthropic's changelog names six of them: Cite check, Jurisdiction survey matrix, Matter board, Playbook deviation board, Regulatory horizon scan, and Tabular review. Going by the names, the associate would look first at Cite check, Jurisdiction survey matrix and Tabular review. The other three, Matter board, Playbook deviation board and Regulatory horizon scan, sit in the same gallery for weeks when his work is different.